# Decision Guide: Can This Participant Send a Screen Share in the Zoom Meeting SDK for Web?

The rules below come from the browser-support reference in the Zoom plugin for Claude, found at `partner-built/zoom-plugin` in anthropics/knowledge-work-plugins. They concern sending a screen share, and they can be taken as a sequence of questions.

**Is the participant on a desktop browser?** If not, the answer is no. Sending a screen share works in desktop browsers only.

**Is the browser Safari?** If so, the answer turns on which of the SDK's two views, Client View or Component View, the app uses.

- For Client View, the participant needs macOS Sonoma and Safari 17+.
- For Component View, earlier Safari versions work.

The reference's list of Safari limitations states the rule more briefly, as screen share sending limited to Safari 17+ on macOS Sonoma; its recommendations are where the requirement is tied to Client View.

**Does the Safari participant expect tab audio or a virtual background?** Neither is available. Safari has no tab audio sharing and no virtual background support.

**What does the browser itself report?** A feature test checks for the screen capture method:

```javascript
const hasScreenShare = navigator.mediaDevices && 
                       typeof navigator.mediaDevices.getDisplayMedia === 'function';
```

A Component View app can also ask the SDK. `checkSystemRequirements()` on `client` returns an object whose `screen` field shows screen share support, alongside `video` and `audio` fields for the other two media types:

```javascript
const requirements = client.checkSystemRequirements();
console.log('Screen share supported:', requirements.screen);
console.log('Video supported:', requirements.video);
console.log('Audio supported:', requirements.audio);
```